Engineers using a parts-sourcing assistant like how carefully it weighs each supplier's datasheet. They dislike that it keeps opening more datasheets. The developer's first idea is to dial down the reasoning, though the reasoning is the part that users value.

Claude Platform has two controls here, and they address different things. The effort parameter governs how thoroughly Claude reasons about each step. A task budget caps the total work across an agentic loop, counting thinking, tool calls, tool results and output. They complement each other, so the assistant on `claude-opus-5-6` can keep thorough steps and still work toward an overall allowance:

```json
"output_config": {
  "effort": "high",
  "task_budget": {"type": "tokens", "total": 64000}
}
```

Task budgets are advisory and in beta, so the request needs the header `task-budgets-2026-03-13`. Claude sees a running countdown and prioritizes its work against it.